Gustavo, a computational chemist, added his old Claude Science desktop app work to Claude and then noticed that his link to Modal was gone. His first worry was the container images and data he had built up there over the past year.

The missing link is expected: Modal connections from the closed Claude Science desktop app don't come over to Claude. His Modal assets are a separate matter, and he keeps his Modal account, images, and data. To work with Modal again from Claude Science in Claude, Gustavo uses the new plugin for Modal, which is available in the Claude Directory at claude.ai/directory/modal. His existing Modal account stays as it was.